**Two terminals: one to poll, one to create a session**

A hobbyist has created the resources and saved the environment key for a self-hosted sandbox poller demo in anthropics/claude-quickstarts. Now he asks how to make an agent do something.

In the first terminal he starts the sandbox side and leaves it running:

```sh
./start.sh
```

The script builds the image first, and healthy output ends with `polling env=env_...`. In the `openshell/` demo it exits before the build if no gateway answers.

In a second terminal he creates a Managed Agents session with the full command from the demo's README, which has this shape:

```sh
ant beta:sessions create ... --initial-event ...
```

The IDs come from `claude-lock.json`, read with the `jq` lines in that README. For `docker-memory/`, the command also takes `--resource "{type: memory_store, ...}"`.